**Q: We already classify data with Cyberhaven. Can the same classification apply to what employees share with Claude?**

Yes. Cyberhaven integrates with the Claude Compliance API, the interface through which security platforms monitor Claude activity, to give enterprise security teams visibility into the data their employees share with Claude. It applies Cyberhaven's data classification engine to chats, files, and projects. The Compliance API provides that kind of conversation content for Claude Enterprise. For Claude Platform, it offers activity feed events, and prompts and model responses aren't available. To get started on Claude Enterprise, have the Primary Owner enable the Compliance API, create an access key, and follow the Cyberhaven setup guide. Owners can create keys limited to their own organization.